Once a reply to a customer review is public, a business has no way to take it back. That permanence is why Claude, when helping a small business answer reviews, is instructed to treat each reply as a draft awaiting approval and to post it only after the owner reads it. The instruction appears in the response-patterns reference of the review-reputation skill, part of the Small Business plugin that Anthropic keeps in the anthropics/knowledge-work-plugins repository on GitHub.